`fallbacks` must be absent from any Claude Messages API retry that carries a `fallback_credit_token`. The token comes from a refusal's `stop_details` and belongs to fallback credit, the beta (`fallback-credit-2026-07-01`) that bills a retry on another model as if the conversation had been there from the start. The two parameters conflict, so a hand-written retry names its target in `model`, includes the token, and does not set `fallbacks`.